`refresh` is the field in a response from the Claude API's beta `mcp_oauth_validate` endpoint that describes the refresh-token exchange attempted on a 401 while a vault's MCP OAuth credential is being validated. Its type is `BetaManagedAgentsRefreshObject` or null, and it is null when no refresh was attempted. Inside it, `http_response` holds the captured HTTP error response from the token endpoint and is populated only when the refresh `status` is `failed`.